"Quoting a date the shop cannot hit is how a plant loses a customer twice" is the stated reason for testing a requested date before promising it. The test uses the planning export to weigh committed work, material lead time and outside-processing lead time against the job's setup and run hours by work center, drawn from the best-ranked hours source for each operation. An unachievable date is reported along with the earliest feasible one. When no planning export exists, a lead time is quoted and marked "not checked against shop load". The procedure is Step 7 of quote-build in Anthropic's Claude for Manufacturing plugin.